**Q: I've been an advisor a long time, and I like knowing where a number came from and how old it is. How does the `/pre-meeting` skill handle that?**

Its template, part of Anthropic's Claude for Financial Advisors plugin, includes a Data Note for this. The note lists each system read, the as-of date that system states, and any source link the read returned. An analytics subject line identifies what the analytics ran on: a saved portfolio's name and date, or "built from today's holdings". That line is omitted when no analytics ran. A fee-basis line appears only when the document includes a read carrying the analytics platform's own advisory-fee assumption. It states what the assumption is and how it differs from the reported performance.